While building an inventory of which automated logins reach which Anthropic workspaces, an operations analyst at a publishing house finds that one older entry comes back with no workspaces at all. She suspects her Terraform lookup is broken.

An empty result can be expected here. In the Anthropic Terraform provider (public beta), the `anthropic_federation_rule` data source reads a federation rule, an authorization rule binding an external OIDC identity to Anthropic. Its read-only `workspace_ids` attribute is a list of strings holding the tagged IDs of the workspaces the rule is enabled for. The list may be empty for older rules that only carry the legacy `workspace_id` binding.

```hcl
output "rule_workspaces" {
  value = data.anthropic_federation_rule.old_rule.workspace_ids
}
```

Her inventory should also record `applies_to_all_workspaces`, since `workspace_ids` is ignored at exchange time when that attribute is true.